Students on a programming bootcamp's homework site ask an assistant to fix their scripts, and now and then an ordinary request comes back with no fix at all. The developer's code only checked for text, so the site showed a blank panel.

The assistant runs on Claude Fable 5.1, which runs safety classifiers. When a request is declined, the API response can carry `stop_reason: "refusal"`. The `stop_reason` field tells the client why the model stopped. This outcome is not limited to harmful input: benign coding requests can trigger it too, as a false positive.

The site should therefore read `stop_reason` on every response and treat `"refusal"` as a case of its own rather than as an empty answer. If harmless homework questions trip it, the developer is looking at a safeguard false positive, a behavior that Anthropic's Claude Fable 5.1 prompting guidance addresses along with refusals and fallback.